`error.details.error_code` is the field of a Claude API error response that identifies an endpoint-specific failure. When `POST /v1/messages/batches`, the call that creates a Message Batch (a group of Messages API requests processed together), fails with one of its own errors, the code appears in this field of the response body. `organization_on_hold` and `enforced_spend_limit_reached` are two such values. Those codes are not the only possible failures, because the endpoint can also return the general HTTP errors that every Claude API method can return.